**`PR_CONNECT_RESET_ERROR` and `ERR_CONNECTION_RESET` with Claude for Government**

`PR_CONNECT_RESET_ERROR`, shown in Firefox under "Secure Connection Failed", and `ERR_CONNECTION_RESET`, shown in Chrome, are browser errors that can appear in place of Claude for Government or its sign-in page. They mean that a web filter, firewall, or proxy reset the connection. The reset can come from the agency's network or from the Claude for Government side. If the same address opens in another browser on that computer, check the proxy and DNS settings of the browser that failed.